At a home-appliance maker, several people experiment with Claude Platform for drafting user manuals, and many of them never pick a workspace when they send requests. The organization is set up so that Anthropic doesn't store prompts or responses. One engineer needs somewhere to attach the company's encryption key, and the default workspace looks convenient because it already exists.

That choice reaches beyond his own project. The company is a legacy zero data retention (Legacy ZDR) organization, and using customer-managed encryption keys (CMEK) means switching a workspace to Standard data retention (30 days). If the key is attached to the default workspace, retention can't be turned off there, even for requests from people who didn't choose a workspace.

The engineer can instead switch a different workspace to Standard data retention and attach the key there. The organization's other workspaces keep Legacy ZDR.